**Q: I'm pretty new to tools with the Claude API. Sometimes Claude starts calling my tool and the call just cuts off halfway because the response ran out of room. Do I need to patch up the broken piece myself?**

Send the request again with a higher `max_tokens` value. The `max_tokens` parameter caps the length of Claude's response, and a tool use block is the part of the response in which Claude calls your tool. When the response hits the cap in the middle of that block, the block comes back incomplete.

The fix for this case, as recorded in the evaluation log of the Claude Cookbook's "Retrieval augmented generation" guide (July 2, 2024), is to retry with a larger limit, which gives Claude room to finish the block. It applies when the `max_tokens` limit is what caused the truncation.